**Q: We load-balance across several Claude API organizations, picking one at random per request. Does that matter for saved Claude Opus 5.6 conversations?**

It does. Thinking blocks from Claude Opus 5.6 work only in the account that produced them or in a linked account, and on the Claude API an account means an organization. If a stored conversation is replayed through an unlinked organization, the API drops its thinking blocks, even though the request can still succeed.

Record which organization each conversation started in, and route its later requests through that same one. If you need to move conversations between organizations you own, ask your account team about linking them.